Activation of the `claude-api` skill, the Agent Skill that gives Claude reference material for the Messages API and Claude Managed Agents (beta), follows one of two paths. The automatic path depends on the code or on the request, such as an Anthropic SDK import or a request for help with the Claude API. The manual path is a typed command, usable in any environment where the skill is installed. A subcommand or prose may follow it, but neither is required:

```text
/claude-api
```